**Enabled the corporate launcher, and now replies fail. Also, how do I keep users from switching it off?**

Check what the launcher passes along. With `claudeCodeProcessWrapperEnabled` on, Claude Desktop on 3P (third-party deployments) starts Claude Code through the launcher named by `processWrapper` in Claude Code's managed settings. That launcher should supply a credential, such as `ANTHROPIC_AUTH_TOKEN`, and either keep `ANTHROPIC_BASE_URL` or set your gateway's URL. Otherwise replies can fail.

To keep users from changing the key, set it in your MDM profile and also on any bootstrap server that the profile names. If the profile holds more than app-behavior keys, it needs `disableDeploymentModeChooser` as well.